`allowed_domains` and `blocked_domains` are optional parameters of the web fetch tool, the Claude Platform tool that lets Claude retrieve webpages and PDF documents. They restrict which domains Claude can fetch from: the first lists the only permitted domains, the second lists domains never to fetch, and the two cannot be combined. On Claude Managed Agents, these fields go on the `web_fetch` entry of the agent toolset. A Messages API tool definition looks like this:

```json
{
  "type": "web_fetch_20250910",
  "name": "web_fetch",
  "allowed_domains": ["example.com", "docs.example.com"]
}
```